**`GET /v2/meetings/{meetingId}/registrants`**

`GET https://api.zoom.us/v2/meetings/{meetingId}/registrants?status={status}` lists the registrants of a Zoom meeting. The `status` query parameter is `pending`, `approved` or `denied`, and the list arrives in the `registrants` field of the response. In the Meeting Automation guide of the partner-built Zoom plugin for Claude, the helper function for this call uses `'approved'` when its caller passes no status:

```javascript
async function listRegistrants(meetingId, status = 'approved') {
  // status: 'pending', 'approved', 'denied'
  const response = await axios.get(
    `https://api.zoom.us/v2/meetings/${meetingId}/registrants?status=${status}`,
    { headers: { 'Authorization': `Bearer ${accessToken}` }}
  );

  return response.data.registrants;
}
```